**How should `target` look when I make a WIF rule in Python? I tried to guess and would rather see the real shape.**

In the Anthropic Python SDK, `target` is an object with a `type` and the service account's ID. This Workload Identity Federation (WIF) example creates a rule named `gha-deploy` with the `workspace:developer` scope and a token lifetime of 600 seconds:

```python
client = anthropic.Anthropic()

rule = client.organization.federation.rules.create(
    name="gha-deploy",
    issuer_id="fdis_01ABCDEFabcdef0123456789XY",
    match={
        "subject_prefix": "repo:my-org/my-repo:ref:refs/heads/main",
        "claims": {"repository_owner": "my-org"},
    },
    target={
        "type": "service_account",
        "service_account_id": "svac_01ABCDEFabcdef0123456789XY",
    },
    workspace_id="wrkspc_01JwQvzr7rXLA5AGx3HKfFUJ",
    oauth_scope="workspace:developer",
    token_lifetime_seconds=600,
)
```

The call passes seven arguments: `name`, `issuer_id`, `match`, `target`, `workspace_id`, `oauth_scope` and `token_lifetime_seconds`. Authenticate with an `org:admin` OAuth token, because this Admin API endpoint rejects Admin API keys.